**The `anthropic-user-profile-id` header**

`anthropic-user-profile-id` is a Claude API request header that attributes a request to the entity behind a user profile. A user profile, part of the beta API, is a record of an entity that a platform serves, such as an end-user of its product. The header's value is the profile's `id`:

```
anthropic-user-profile-id: uprof_011CZkZCu8hGbp5mYRQgUmz9
```

Messages requests, Message Batches requests and token counting requests can all send this header.